**Q: If Claude finds nothing about a workstream, isn't it cleaner to just leave it out of the status report?**

Leaving it out hides the gap. Sometimes there is no Slack discussion on a workstream, or the Google Drive files haven't been updated, and Claude has nothing to report from. In that case an entry reading "no progress documented" is better than a report in which the missing information has been silently smoothed over. You can set this behavior in your Claude.ai prompt with one line:

```
If you don't find information for a work stream, note that explicitly rather than omitting it.
```

The report then shows which workstreams had no updates in the connected tools.